To spot anomalies in a column, one check is to list its bottom 5 least common values. At the other end, the top 5-10 most common values are reported with frequencies. Alongside these go the null count, the null rate, the distinct count and the cardinality ratio, which is the number of distinct values divided by the total. Every column receives these checks under the `/explore-data` skill, which Anthropic ships in the data plugin of the anthropics/knowledge-work-plugins repository.